**How to use Illustrative Mathematics materials in `k12-lesson-plan-creation`**

The `k12-lesson-plan-creation` skill (GitHub repository anthropics/k12-teacher-skills) draws on Illustrative Mathematics (IM) lessons through the Learning Commons Knowledge Graph and limits what may reach the teacher. Its procedure runs as follows.

1. Resolve the standard with `academicSubject="Mathematics"` to obtain its `caseIdentifierUUID`.
2. Request curriculum lessons. This call needs only that identifier, so it goes out in the same parallel batch as the prerequisite, learning-component and misconception calls.

   ```
   find_curriculum_lessons(caseIdentifierUUID=<uuid from step 1>, author="Illustrative Mathematics")
   ```
3. Select the single most relevant lesson, putting grade-level match first.
4. Fetch the lesson overview and activity materials in one call. It comes after the batch because it depends on the returned `lessonIdentifier`, the only other value shared between calls.

   ```
   find_materials_for_lesson(lessonIdentifier, materialSource=["lesson", "activity"])
   ```
5. Extract three things: activity names and sequence, the problem types and unknown positions addressed, and explicit discourse moves. Discard full activity narratives and student-facing text, which must not be reproduced verbatim.
6. If the teacher has not confirmed using IM, scan the working notes before proceeding. Remove every mention of "Illustrative Mathematics," "IM," any MLR name (MLR 1–8), "Compare and Connect," "Stronger and Clearer Each Time," and any IM lesson or activity title.

The last step enforces the same rule as the Copyright guardrail in the skill's SKILL.md: a teacher who has not confirmed IM must not receive IM-specific terminology, either in the lesson or in chat.